Calling `.input()` on a tool call from `client.messages()` will not work in Java, because neither `ToolUseBlock` nor `ServerToolUseBlock` defines that method. With the Anthropic Java SDK, those non-beta Claude API blocks expose the arguments through `._input()`. Use `.convert(Map.class)` for untyped access. For a typed result, declare a record, or put `@JsonProperty` on the fields of a class:

```java
record MyInput(String city) {}

block._input().convert(MyInput.class);
```

The block that does offer `.input(MyInput.class)` is the beta one, `BetaToolUseBlock`.